A developer without admin rights can still have Claude review a change they have made and work on its feedback and failing checks, helping to ready it for merging. The route is Claude Code, using this command:

```
/ship
```

The repository's branch rules and the developer's own permissions determine what can actually merge. Bringing a whole team under a single policy is a separate step, taken when an admin turns on Anthropic's Claude Ship.